Stale `utun` interfaces in the output of `ifconfig` are a sign, on macOS, that a VPN client left something behind. After a VPN client is disconnected or uninstalled, a tunnel interface or routing rule can remain, and Claude Code may then fail to connect to the Claude API even though `curl -I https://api.anthropic.com` succeeds. Run the command and look for those interfaces:

```bash
ifconfig
```

Then remove the VPN's network extension in System Settings.